**Q: New to Claude Code. I typed `/model default` and it said `Claude Code couldn't read your organization's managed settings to check which models they allow`. Does that mean the default model is banned at my company?**

Not necessarily. This wording of the "Can't switch to the default model" error reports that the check couldn't run. Your organization's managed settings can restrict which models you use, and Claude Code was unable to read them. It won't apply the switch to the Default model unchecked, so it refuses and your session keeps the model it already had. Restart Claude Code first. If the same message keeps coming back after that, ask your administrator to check the managed settings.